**Keeping the workspace ID in deployment configuration**

A team that prefers to set its workspace ID per environment rather than in PHP code can use a variable. Which one depends on the platform:

```bash
# Claude Platform on AWS
export ANTHROPIC_AWS_WORKSPACE_ID="your-workspace-id"

# Claude Models on Google Cloud (Anthropic managed)
export ANTHROPIC_GOOGLE_CLOUD_WORKSPACE_ID="your-workspace-id"
```

The first applies to `Anthropic\Aws\Client` and the second to `Anthropic\GoogleCloud\Client`, both beta classes in the Anthropic PHP SDK. Setting the variable stands in for passing `workspaceId:` to the constructor.